**Worked example: sorting four tickets for Claude Models on Google Cloud (Anthropic managed)**

A platform engineer maintains an application that calls Claude Models on Google Cloud (Anthropic managed), the offering in which Anthropic runs the Claude API and customers reach it through a Google Cloud project. Four internal tickets are waiting on Monday morning.

**Ticket 1: "Finance doesn't understand a charge on the bill."** Billing for this offering falls to Google Cloud. The engineer sends the question to Google Cloud Support at cloud.google.com/support.

**Ticket 2: "A new teammate can't get access."** Access is also on the Google Cloud side. Identities that call this offering are granted IAM roles on the project, such as `roles/claude.user`, so the engineer checks that grant first. If outside help is needed, Google Cloud Support takes access questions, just as it takes questions about the Google Cloud account.

**Ticket 3: "We have questions about our rate limits and about an error the API returned."** Both topics concern Claude, so the engineer contacts Anthropic Support, whose scope includes models, API errors, and rate limits.

**Ticket 4: "Is the model we use going away, and what should replace it?"** The engineer looks this up before contacting anyone. Anthropic retires older Claude models regularly as safer and more capable ones launch. Its Model deprecations page, https://platform.claude.com/docs/en/about-claude/model-deprecations, lists every API deprecation with recommended replacements. Any remaining question about the model goes to Anthropic Support.

Tickets 1 and 2 involved money and access and went toward Google Cloud. Tickets 3 and 4 involved Claude and its API and went toward Anthropic.